Six minutes is the longest that Google lets one extension operation run. A large job given to the beta Claude for Google Workspace extension, such as restyling a long Slides deck, can therefore halt before it is finished. Splitting the work helps: try ten slides or one tab per request, or tell Claude to continue where it stopped. The error tied to this limit reads "Exceeded maximum execution time".